An accountant who maintains a small reporting script needs one label changed in a template saved years ago as Windows-1252. Another program still reads that template, so the encoding has to stay. Claude Code's Edit tool refuses the file because it isn't valid UTF-8.

When Edit, Write, or NotebookEdit refuses such a file, the error message gives Claude two routes. Claude can make the change with a shell command that keeps the file's encoding, or it can ask the user whether to convert the file to UTF-8 first. For this template, the shell command is the route that fits.

A third path exists and carries a cost. Claude can delete the refused file and create it again with Write, but the new file is UTF-8, so the original Windows-1252 encoding is lost.